**Do and don't: agents that read outside text (Claude Managed Agents, beta)**

Text that someone outside your team can write is *untrusted input*, and it can instruct an agent to use a *powerful tool*: `bash`, `write`, `edit`, `web_fetch`, `web_search`, an MCP or custom tool that writes or sends data, or any tool that uses a credential.

**Classifying input**
- Do check the agent's tools and credentials whenever it reads webpages, search results, tickets, emails, uploads or repository files.
- Don't trust text because it arrived through your own plumbing. Relayed end-user messages, MCP server results and custom tool results carrying outside text are untrusted too.

**Shell and web tools**
- Do swap `bash` for a custom tool with a single job when the agent reads tickets, emails or uploads and `bash` comes with a credential.
- Don't leave `bash` unattended if it has to stay. Approve each call with `always_ask`.
- Do disable the web tools, or restrict them to sites you operate or trust, when the agent can also write files or change records.

**MCP servers**
- Do set `default_config.enabled` (java, php: `defaultConfig.enabled`; csharp, go: `DefaultConfig.Enabled`) to `false` and enable tools by name.
- Don't accept the default, which enables every tool the server exposes and leaves later additions on.
- Do remove servers the agent does not use.
- Do use `always_ask` on an MCP tool that writes, when the agent reads MCP results or repository files and either the changes cannot be undone or tool-result text should not be enough to trigger the call.

**Repositories**
- Do mount only GitHub repositories you trust, whatever tools the agent has.
- Don't expect a review step. With `read`, skills in `.claude/skills` load as agent instructions.